**Q: Should I clone my Claude Managed Agents agent and make a "self-hosted version" of it, so its bash commands execute on our machines?**

There's no need for a clone. In Claude Managed Agents (beta), the model, prompt, and tools are set on the agent, while the environment decides where tools and code run. The same agent definition therefore works in an Anthropic-run cloud environment and in a self-hosted sandbox on your own infrastructure.

To switch, keep the agent as it is, create an environment of type `self_hosted`, and reference that environment's ID in new sessions and deployments. You also have to run a worker, the program that carries out the agent's bash and file tool calls on your machines and returns each result.